**Q: If a work center isn't in our plant setup, data-consolidate leaves its cell blank instead of guessing, right?**

Yes. The `data-consolidate` skill in the Claude for Manufacturing plugin maps each work center to its cell through the `Machine classes` table in the Plant context, the plant profile that the `onboarding` skill maintains. The mapping uses two columns of that table, `Work centers` and `Cell`.

When a work center turns up in the data but the map does not list it, the skill names that work center and leaves its cell null. It does not guess the cell from the work center's name, however suggestive the name may look. Only the table decides which cell a work center belongs to.